**Q: Two clusters, one trained MultiVI model. How do I compare them in genes and in peaks?**

A trained MultiVI model has a differential method for each modality. Use `model.differential_expression` for RNA and `model.differential_accessibility` for ATAC. The MultiVI reference in the scvi-tools skill of Anthropic's bio-research plugin gives both methods the same three arguments: `groupby` names the grouping, while `group1` and `group2` name the two groups being compared. Its example groups cells by Leiden cluster with `groupby="leiden"` and compares cluster `"0"` against cluster `"1"`, with the labels passed as strings.

```python
# Differential expression (RNA)
de_results = model.differential_expression(
    groupby="leiden",
    group1="0",
    group2="1"
)

# Differential accessibility (ATAC)
da_results = model.differential_accessibility(
    groupby="leiden",
    group1="0",
    group2="1"
)
```